Jonas moved from VS Code to Cursor last spring. When a colleague showed him Claude working in a panel beside her files in VS Code, he figured he would have to switch editors again to get the same thing.

He can stay where he is. The Claude Code extension for VS Code also installs in Cursor, and in other editors built on VS Code. In Cursor, Jonas can open the link `cursor:extension/anthropic.claude-code` and click **Install**, or search for "Claude Code" in the Extensions view. Someone on a different VS Code-based editor can get the extension from the Open VSX marketplace. Extension marketplaces are third-party software, which Anthropic doesn't endorse, maintain, or audit. After installing, Jonas opens Claude Code and signs in.